`x-api-key` and `Authorization: Bearer` are two Claude API authentication headers, each matched to its own credential type. `x-api-key` takes an API key and nothing else. `Authorization: Bearer` takes an access token that comes from `ant auth login`, the sign-in command of the `ant` CLI. With a CLI login, the header in a `curl` call looks like this:

```bash
-H "Authorization: Bearer $(ant auth print-credentials --access-token)"
```